**What goes in the body when I create an action link?**

*I figured the request body for a Claude API user profile action link would need the profile ID plus some settings. What do I actually have to send?*

The body has a single parameter, `action`. In the beta Create Action URL endpoint (`POST /v1/user_profiles/{user_profile_id}/action_urls`), `action` is of type `BetaUserProfileAction` and specifies the action that the person who opens the URL takes. The profile ID is not a body parameter, because it travels in the path as `user_profile_id`.

A complete body looks like this:

```json
{
  "action": {
    "type": "enroll_end_user"
  }
}
```

Here `action` is an object with a `type` field, not a bare string. This value means that the end user the profile represents enrolls in a program.